A solo lawyer setting up Anthropic's litigation-legal plugin is never asked about board memos, reserve memos or directives to outside counsel. Claude asks instead how client updates read and how often they go out, what template the retainer or engagement agreement follows, and how privileged material is marked and reviewed. Legal hold also comes up, on the reasoning that once litigation is anticipated a solo has preservation to think about too. Together these make up the solo house style questions in the `/cold-start-interview` skill of the claude-for-legal repository.